LG CNS validated its Claude Code approach on the project management system (PMS) of a Korean construction company. The system was 20 years old and covered everything from winning an order through final settlement. It had to move onto a modern stack with a fixed deadline and a tightly constrained budget. Anthropic's case study says conventional delivery would have needed at least twice the available time and money, at an estimated several billion Korean won. Offshore development did not change that calculation, since dozens of developers writing in parallel against a poorly documented codebase makes consistency harder.